**Q: What sorts of browser state changes can the Claude Messages API represent? I'm mostly curious whether downloads are covered.**

Downloads account for most of them. `BrowserStateChange` in the Claude Messages API is a union, meaning a value is one of four types. One concerns tabs: `BrowserStateChangeTabOpened`. The other three concern downloads: `BrowserStateChangeDownloadStarted`, `BrowserStateChangeDownloadCompleted` and `BrowserStateChangeDownloadFailed`. A download's start, its completion and its failure therefore each have a separate type, while the opening of a tab is the only tab-related type in the union. Those four make up the full list for `BrowserStateChange`.